**Q: Where does the compliance activity feed show the human review rule after a Workspace Policy change?**

Look at `human_review` on the `org_workspace_policy_updated` activity from the Compliance API's `GET /v1/compliance/activities`. The field reports whether a Workspace that retains inference data must have human review on or off once the update is applied.

Three `type` values exist. With `optional`, a Workspace may have human review either on or off. With `required_enabled`, a Workspace that retains inference data must have it on. With `required_disabled`, such a Workspace must have it off.

```json
{
  "type": "org_workspace_policy_updated",
  "human_review": { "type": "required_enabled" }
}
```

That snippet leaves out the activity's other fields. `human_review` may be null, and it is included only when the organization is enabled for it.